Permission policies in Claude Managed Agents come in three types: `always_allow`, `always_ask` and `auto`. The `auto` type has three outcomes of its own. Policies have per-tool config, so configuration is available at the level of the individual tool. Two event fields relate to permission policies, and they are named `evaluated_permission` and `evaluation`.